**The signal for a rare schema miss on newer Claude models**

Rarely, a Claude API response produced with structured outputs (output constrained to a JSON schema) fails to match that schema. A developer who wants to notice those occasions should read the response's `stop_reason` field. On models that came after Claude 5.5, the value that can flag the mismatch is `schema_enforcement_failed`.